`awsCredentialExport`, the Claude Code setting for a command that prints AWS credentials as JSON for Amazon Bedrock, always runs when it is set. Claude Code makes no check of the ambient credentials before running it. That differs from `awsAuthRefresh`, the setting for a command that refreshes the `.aws` directory, where Claude Code first checks the current credentials against STS and runs the command only if the check fails.